# Help desk notes: members using Claude for M365 under the Enterprise Admin Console

These notes are for support staff whose organization manages the Claude for M365 Office add-ins from the Enterprise Admin Console. Members there sign in with a Claude account and connect to the organization's provider.

**"I can't find dictation" or "icon search is missing."** This is expected, since both features are unavailable to members managed from the console.

**"Does Anthropic get the file I attached?"** Files these members attach are not uploaded to Anthropic. The add-in also skips sending their diagnostic traces to `api.anthropic.com`, a route it can use for other Claude account sign-ins. Metrics still go to Anthropic.

**"Do my requests to the model show who I am?"** Give both halves of the answer. No account ID or email address is among the identifiers on the member's model requests. Where Microsoft sign-in is used, however, the add-in sends a token to the organization's gateway or Foundry resource, and that token identifies the member.

**"I heard that usage data goes to Segment."** That described an earlier arrangement. Anthropic's server sent Claude for M365 usage events to Segment, a third-party analytics service, until September 23, 2026. Those events included the text of rating comments, along with any job role entered during onboarding or in a later survey. Usage events now go to Anthropic rather than to a third party, and for console-managed members they carry the identifiers of a Claude account sign-in.

**"Can an admin switch usage events off for me?"** No add-in setting stops usage events or error reports in this kind of deployment, and the organization's setting that turns off third-party analytics does not apply to these members.